**Everything in an answer was true, yet the judge in the Cookbook RAG eval marked it false. Why?**

Accuracy alone wasn't enough. In the recorded evaluation of the Claude Cookbook retrieval augmented generation (RAG) guide (July 2, 2024), the LLM judge, Claude 3.5 Sonnet, failed any answer that it found had dropped a critical piece of information from the reference answer, even when the rest was right.

One case involved streaming. The generated answer correctly said that tool_use deltas carry partial JSON strings for the `input` field and that text deltas are simple text updates. It did not mention that there may be delays between tool_use streaming events. The judge called that a meaningful omission of a key technical detail and set `<is_correct>` to `false`.